The Inbound Blocked List APIs of Zoom Phone include four endpoints for an account's inbound block rules. In the granular OAuth scopes reference of the partner-built Zoom plugin (anthropics/knowledge-work-plugins), adding, updating and deleting a rule use the `inbound_block_rule` resource, while listing rules uses `list_inbound_block_rules`. These account-level scopes appear only with an `:admin` or `:master` suffix, never bare. The `:admin` set is:

```
phone:write:inbound_block_rule:admin
phone:update:inbound_block_rule:admin
phone:delete:inbound_block_rule:admin
phone:read:list_inbound_block_rules:admin
```